An HTTP client or proxy that retries on its own, or two replicas refreshing the same customer at once, can resend a spent refresh token, and a resend later than 30 seconds breaks that customer's connection in Claude Platform Linked billing (beta). Switch those retries off for the refresh call, and persist each new refresh token ahead of any use of its access token. Keep refreshes in a single service, serialized per customer. With replicas, the tool is a shared lock spanning the read of the old tokens through the write of the new ones.